To read the transcript of one remote session through the Claude Compliance API, a caller places that session's identifier in the request path and sends a GET request. The identifier fills the `claude_remote_session_id` placeholder, which sits between `remote` and `messages` in the path. The operation is documented under the name "Retrieve remote session messages".

```
GET /v1/compliance/apps/sessions/remote/{claude_remote_session_id}/messages
```